**Once a customer drops EFS on Bedrock, who stores their retained requests? I assumed they'd keep landing in the same bucket.**

Amazon takes over. Enterprise Frontier Safeguards (EFS) is what keeps retained prompts and responses in customer-controlled storage. Without it, Amazon stores and reviews that end customer's retained requests.

The switch on Amazon Bedrock has two steps, whether the end customer chose to leave or lost approval. First, change your code to send their requests without a project. Second, disable the project's enrollment by running `aws bedrock put-trusted-access-program-project-enrollment` with `--opt-in disabled`. Keep that order, because after the enrollment is disabled, requests that still name the project can fail with a 400 error.